**`sessionStatusLine` and `cost.total_cost_usd`**

`sessionStatusLine` is a Claude Desktop managed configuration key that names a program to run for the session status line. In v5.1231.0 (2026-11-10), the data passed to that program gained the field `cost.total_cost_usd`. The field comes with one condition: the program receives it only while the key `inferenceModelPricingEnabled` is on. A program written for this setting should not count on the value when that key is off.